**I'm wiring up log ingestion for Claude Platform on AWS. Which CloudTrail filter catches Anthropic staff viewing our content?**

There isn't one, because those records don't go to AWS CloudTrail. Claude Platform on AWS is covered by Access Transparency, and its events are generated within Anthropic's Compliance API, where a human view appears as an `anthropic_access` activity on the Activity Feed. Point your ingestion at that feed. To read it, sign in to the Claude Console from the AWS Console with the Admin role and turn on the **Compliance API** toggle on the Compliance page. Your IAM policy must allow `UpdateComplianceSettings` for the toggle and `ListComplianceActivities` for the feed, and the `AnthropicFullAccess` policy includes both. Access Transparency itself also has to be enabled.